The Usage and Cost Analytics API, which is in beta, lets you query usage and cost data for Claude Models on Google Cloud (Anthropic managed). Among the three predefined IAM roles, only `roles/claude.admin` allows its usage and cost calls. The Claude Console presents usage and cost data as well, on two pages named **Usage** and **Cost**, for anyone who would rather view it than write a query.